Marta maintains internal tooling for a logistics company and has written her first few hooks for a Claude Code plugin. Hooks are the event-driven automation a plugin can add. Before her colleagues install the plugin, she wants some way to check her work other than trying it and hoping.

The plugin-dev toolkit in the anthropics/claude-plugins-official GitHub repository has tools for this. Its hook-development skill includes three utility scripts that validate, test and lint hook implementations before deployment. `validate-hook-schema.sh` examines the `hooks.json` configuration file. `test-hook.sh` runs a single hook script against sample input. `hook-linter.sh` reads hook scripts for common issues and best-practice violations.

Marta finds all three in `plugins/plugin-dev/skills/hook-development/scripts/`. Each looks at a different thing: the configuration, the script's behavior, or the script's code.